**Order of recovery after a failed slash command operation**

Retrying comes last in a five-step recovery sequence for a failed operation in a Claude Code slash command. The user first reads the operation logs (`cat /tmp/operation.log`), then verifies system state (`/check-state`), rolls back if needed (`/rollback-operation`), fixes the underlying issue and finally runs `/retry-operation`. Three warnings precede these steps:

```markdown
  WHAT THIS MEANS:
  - Changes may be partially applied
  - System may be in inconsistent state
  - Manual intervention may be needed
```

Both the warnings and the sequence belong to the recovery-guidance template in `documentation-patterns.md`, a reference of the command-development skill in Anthropic's plugin-dev plugin.